Month-long threads in a novel-translation workbench would be unmanageable without the summary step that the team built on purpose, and translators also use a "start over" button that opens a new conversation. An audit on Claude Mythos 5.1 lists both among the app's history edits.

Preserved thinking on the Claude API makes each `thinking` block valid only against the system prompt, tools and messages it was produced under, so rewriting earlier turns costs the reasoning after that point. These two edits are deliberate, and simply deleting them, the fix for accidents, would remove something the product needs.

Replace a deliberate edit with its append-only form, which leaves what was already sent unchanged. If no such form exists yet, measure the edit and then decide. Measuring means replaying a test slice with the beta header `thinking-binding-controls-2026-08-01` and `thinking.block_binding.prefix_mismatch_behavior` set to `"drop_block"`.